To see how your inference provider responded when risk detection checks keep failing on a self-hosted Claude Managed Agents server, find the `call failed` lines in the server log and read `status`. Then verify two things: that you've satisfied the provider's requirements, and that the server's inference credential has access to the model that the checks depend on, `claude-haiku-5-5`.